A script at an escape-room franchise tries to give an agent's GitHub project a new token by naming the project's URL, and its author finds no argument that takes one. In Claude Managed Agents, a repository mounted on a session has a resource ID of its own, and the token update call identifies the repository by that ID. The Java SDK obtains it by listing the session's resources:

```java
var listed = client.beta().sessions().resources().list(session.id());
var repoResourceId = listed.data().get(0).asGitHubRepository().id();
```

`data()` holds the listed resources, `get(0)` picks the first, `asGitHubRepository()` reads it as a GitHub repository, and `id()` gives the resource ID. Position `0` applies only when the repository is the first resource listed. The value then becomes the first argument of `client.beta().sessions().resources().update(...)`, in the SDK's beta namespace.